Two different questions can be asked about a Slack channel's Claude Tag configuration: what was saved on the channel, and what is in effect once broader levels have filled the gaps. The Claude Tag API (beta, limited to Claude Enterprise organizations) answers the first unless told otherwise. For the second, a `GET` request that returns channels or workspaces sends a query parameter with the value `true`. That parameter is `include_inherited`, which defaults to `false` and is spelled `includeInherited` in the Java and PHP SDKs and `IncludeInherited` in the C# and Go SDKs.